After a productive afternoon of rethinking a blocked project, a microbiologist has five possible new directions and no way to compare them. The one that sounds most exciting may also be the slowest.

The Problem Inversion Strategies reference in Anthropic's Bio-Research plugin, within the scientific-problem-selection skill, handles this in Phase 4 of its workflow, Evaluate Alternatives. Every alternative generated is assessed on five criteria:

- Scientific value: how interesting is it?
- Feasibility: how hard is it to execute?
- Timeline: how long will it take?
- Impact: how does it compare to the original plan?
- Your advantage: does the researcher still have an edge here?

The microbiologist can put the same five questions to each of his five directions and compare the answers side by side.